**Is there any record when a Bundle's repositories change?**

*Someone asked me how we'd notice that the repos on one of our Claude Tag Bundles were changed. I assumed I'd have to poll the lists and diff them myself. Does anything get logged?*

Yes. Changing a Claude Tag Bundle's repositories records an event in the Claude Tag Activity Feed. The repositories are the Bundle's write access and read-only lists, which give Claude GitHub access from Slack. You can look up the specific event in the Claude Tag Activity Feed events reference:

https://platform.claude.com/docs/en/manage-claude/claude-tag-api/activity-feed-events

Reading the lists is still how you get their current contents, through the Claude Tag API, which is in beta and available to Claude Enterprise organizations only.